Because AI can still hallucinate, citations and outputs need checking every time, and final judgment should stay with a person while AI handles first passes, triage and drafts. Mark Pike of Anthropic's legal team said, "we want to make sure that we're verifying and checking citations to make sure the AI is not making things up." His workflows send results to lawyers for approval instead of bypassing them. Anthropic's December 2025 guidance for legal professionals files this under the heading "Build in human oversight."